Before switching a variant-calling workflow to a newer sarek release, two steps are advised: look through https://github.com/nf-core/sarek/releases for breaking changes, and change the version written into each command. Those commands are pinned to 3.7.1, as in this one:

```bash
nextflow run nf-core/sarek -r 3.7.1 -profile test,docker --outdir test_sarek
```

The advice comes from the nf-core/sarek reference file, which belongs to the nextflow-development skill in Anthropic's Bio-Research plugin (GitHub repository anthropics/knowledge-work-plugins).